**Facebook Ads Optimizer - Automations.app: can it shift budget between my Meta ads?**

It can review a proposed shift, but it won't make one. The relevant skill in this Claude marketplace plugin is `facebook-ads-budget-bidding`, and the listing states plainly that it makes no account or budget changes. What it does is review Meta Ads on four fronts: spend pacing, cost targets, delivery constraints and proposed reallocations. If you are considering moving spend from one place to another, the skill can review that reallocation, while the account and its budgets remain untouched by it.